**Switching to an earlier model mid-conversation**

Consider a conversation that begins on Claude Fable 5.1 and then continues on an earlier model, with the full history sent along. The thinking blocks that Claude Fable 5.1 wrote do not carry over, because the API drops them from that request. Continuing on the same model, or on a newer one, is the only route by which those blocks survive between turns. Claude Mythos 5.1 blocks follow the same rule, which limits preserved thinking to the producing model and newer models.